`tasks/list` is a method from the `2025-11-25` tasks specification of the Model Context Protocol (MCP), and it does not exist in the Tasks extension defined by SEP-2663 (created 2026-04-27). Its absence has a security benefit: without the method, a server cannot inadvertently reveal to one caller that another caller's tasks exist. The SEP counts this as an improvement over the `2025-11-25` design, in which a poorly scoped list could expose unrelated task IDs.